Whether and how a device can be removed, how its batteries are replaced, where replacement parts come from and whom to contact are examples of what withdrawn or discontinued participants in an implantable device study may be told. A protocol for such a study should discuss the information these participants will receive. The NIH/FDA clinical trial protocol template in Anthropic's anthropics/healthcare repository, used by the clinical-trial-protocol skill, places that discussion in Section 7.2, Participant Discontinuation/Withdrawal from the Study.